**`BetaDeletedSkill`**

`BetaDeletedSkill` is the object that the Claude API's beta Delete Skill endpoint (`DELETE /v1/skills/{skill_id}`) returns. In the example 200 response below, `type` has the value `skill_deleted`, and the skill's ID appears twice, once under `id` and once under `skill_id`.

```json
{
  "id": "skill_01JAbcdefghijklmnopqrstuvw",
  "skill_id": "skill_01JAbcdefghijklmnopqrstuvw",
  "type": "skill_deleted"
}
```